An engineering lead at a tutoring company has a working prototype that analyzes Zoom lessons with free models. Real customers start using it next month, tutors often share their screens, and she has to pick a model for the live service.

The Zoom plugin in the anthropics/knowledge-work-plugins repository has a guide to AI integration with RTMS, Zoom's feed of meeting media, and it makes a specific recommendation for production: OpenRouter with `google/gemini-2.5-pro`. The guide says this model supports vision and XML tagging.

Vision matters for her tutors because the same guide says the free OpenRouter models (Gemma, Qwen and DeepSeek) have no image support and can't analyze screen shares. It also lists context limits and rate limiting as drawbacks of those free models. The guide's variable for an OpenRouter key is this one:

```bash
OPENROUTER_API_KEY=sk-or-...
```